**An `iss` value arrives from a server that never advertised it**

Suppose a Model Context Protocol (MCP) client receives an authorization response containing an issuer parameter, `iss`, but the server's metadata lacks `authorization_response_iss_parameter_supported`. The client does not throw the response away. It checks the value against the issuer it expected, may accept it if they match, and always rejects it if they differ. RFC 9207 §2.4 recommends discarding in this case, though only as a SHOULD subject to local policy; comparison is the behavior chosen by SEP-2468 (2026-03-25).